A calculator tool is the Claude Cookbook's suggested fix for arithmetic mistakes in Claude's answers about charts. The recipe on charts, graphs and slide decks, published March 3, 2024 with code that calls `claude-sonnet-5-5`, noted that repeated sampling of the question "What was 2016 revenue per retail unit sold?" occasionally produced a wrong final figure because Claude botched the calculation. That question requires dividing $365 million by 18,761 units. Providing Claude with a calculator tool is meant to keep errors of this type out of the result.